For the desktop extension allowlist in Claude Desktop to populate the registry of available extensions, machine-level policy must not stand in its way. If an organization has previously configured Enterprise policy controls on user machines, those controls take precedence over the in-app allowlist. A Team or Enterprise plan Owner who enables the allowlist should therefore check two settings and make sure that neither has the value "false": `isDesktopExtensionDirectoryEnabled` and `isDesktopExtensionEnabled`.